# Questions about the Marketing plugin and connectors for Claude

**What does the Marketing plugin cover?**
It supports three kinds of work across marketing channels: content creation, campaign planning and performance analysis. It also helps with brand voice consistency, competitor tracking and reporting on what's working. Marketers working in Claude Cowork can add it when setting up a task such as building a campaign brief.

**Which plugin command drafts marketing copy?**
That is `/draft-content`. The command handles six formats: blog posts, social media, email newsletters, landing pages, press releases and case studies.

**Is the draft tailored to where it will appear?**
Yes. `/draft-content` applies channel-specific formatting, and SEO recommendations come with it. A marketer who needs a press release or a landing page for a launch can use this one command for either.

**How does Claude get to work with the tools a marketing team already uses?**
Through connectors. A connector lets Claude use one of your tools, and you add one for each tool you want Claude to use. A team that wants Claude working with three tools adds three connectors.

**Why connect tools at all?**
Claude is more powerful when it works directly with your systems.

**Who decides what Claude can reach?**
You do. The user controls permissions and access for the tools that Claude works with.